The worker helpers for self-hosted Claude Managed Agents (beta) run the claim and keep-alive loop on the worker, so your own code doesn't call the claim and keep-alive endpoints directly. Two other kinds of call sit outside that loop: queue statistics and stop requests. You make those from your monitoring or operations tooling. On Claude Models on Google Cloud (Anthropic managed), you write your own worker, which calls the Environments Work endpoints.